**Our naming standard gives each workspace one fixed bucket name. Does that clash with EFS after a deletion?**

*Someone removed the Amazon S3 bucket that a production workspace had been using, and the standard says the replacement gets the identical name.*

Make an exception to the standard here. With customer-owned storage in Enterprise Frontier Safeguards (EFS, beta), a deleted bucket that a workspace has used shouldn't be created again under the same name while its storage destination is still listed. You can check that under **Storage destinations** on the Data retention page of the Claude Console, with **Organization** selected at the top.

Set up a new bucket with a new name instead. Adding a suffix to your usual pattern gives you one.